After replaying fifty support tickets at several reasoning depths, the developer of a bike-shop help desk has a table of pass rates and costs from the Claude API, and no clear idea what it means.

That table is an effort curve: quality and cost at each value of `output_config.effort`, on one model. It reads in one of three ways. A flat curve means the lower setting does this workload's work. A steep curve means the higher setting is earning its cost, which is now a measured number instead of a fear. A mixed curve means some tasks flip between settings, and those tasks should be named.

She should compare outcomes ticket by ticket and label the curve flat, steep or mixed. On single runs, a gap of a task or two in pass rate is within noise, so a small gap calls for repeat trials.